Rosalind runs a small catering business and talks to more than one AI assistant during the week. On Monday she works out a shopping and prep schedule in one chat, and on Wednesday she opens a different assistant and finds that it knows nothing of Monday's work. She wants one place where her to-dos and daily plan live, whichever assistant she happens to be using.

Taskaid, listed in the Claude marketplace, is built for this. It is a personal workspace for task management and day planning, and every assistant that Rosalind connects to it shares the same workspace. Because the tasks and plans sit in Taskaid and are not confined to one conversation, work she starts in one chat, or in another assistant, carries on where it left off.